**A small terminal window can block Remote Control from starting**

To ask whether you trust a directory, Claude Code's Remote Control server mode needs room to display what that trust turns on. A window that is too small for it, or a terminal that never reported its size, makes `claude rc` (short for `claude remote-control`) print a message that begins with `Error: Workspace not trusted.` Making the window bigger or switching to an ordinary terminal window addresses the cause; rerun `claude rc` afterward.